**What the diff drawer shows**

In the full report viewer for eval hill-climbing on a Claude-powered app, a click on a variant row in Summary brings up a diff drawer. The hunks shown there should point at files in the user's own repository, ready to apply as they stand, and never at a scratch copy under `.claude/hillclimb/`. Iterating on a temporary copy does not change this: the diff is made from the original file. The drawer's content comes from the patch that each `/claude-api hillclimb` round saves, `vN/change.patch`.